Pairing the end of a grading cycle with its beginning, and recording its tokens, needs only the `span.outcome_evaluation_end` event in Claude Managed Agents (beta). Token counts sit in `usage`: `input_tokens`, `output_tokens`, `cache_creation_input_tokens` and `cache_read_input_tokens`. The outcome being graded against its rubric is identified by `outcome_id`. Pairing code must allow for one exception: an interrupt that arrives before any `outcome_evaluation_start` has fired leaves nothing to point to, so the reference is an empty string. That reference is the `outcome_evaluation_start_id` field.